**Q: How much of Datadog's API does Claude Tag's connector open up? Could Claude end up creating keys or managing users?**

Not through the connector as it's created. It comes with path prefixes (the API route beginnings Claude may call) covering Datadog's read and query routes: metric, log, trace, and RUM queries, plus monitors, downtimes, dashboards, SLOs, notebooks, events, hosts, service definitions, and incident search. Datadog's management routes for keys, users, integrations, and log configuration fall outside those prefixes, so Claude can't call them through this connector. An admin can edit the credential to narrow the connector further or to allow another route.